**Q: Which tool calls in Claude Managed Agents wait for my approval if I configure nothing?**

MCP tool calls do, and calls from the prebuilt agent toolset don't. This is controlled by permission policies, which govern server-executed tools, meaning the agent toolset and the MCP toolset. Custom tools fall outside them, so you gate those yourself.

There are three policy types. `always_allow` runs a call with no confirmation, `always_ask` pauses until you send a `user.tool_confirmation`, and `auto` has the server evaluate each call. The agent toolset defaults to `always_allow`. The MCP toolset defaults to `always_ask`, so that new MCP tools cannot run unapproved. No toolset uses `auto` unless you set it.